Remove Plugin Installation Setting, in the Claude API's Plugins API for Claude Enterprise organizations, can respond with `503` and `x-should-retry: true` when several installation-setting writes for the same Plugin arrive at once. The way to handle that response is to wait a second or two and then send the same removal again. If the repeated request returns `404`, the installation setting is already gone.